**Q: New to Claude Tag. Does anything check what Claude does in a Slack session, or does it just run whatever it decides to?**

Something does check. Claude Tag sessions run in auto mode, in which Claude's permission checker reviews each action Claude is about to take. The checker can flag an action or stop it. If it stops work your team considers routine, such as a staging deployment, an admin can add an auto mode allow rule, a plain sentence that pre-approves one action for a channel, a workspace, or the whole organization. Allowed actions then run without anyone approving them in the moment, so such rules should be narrow. The checker continues reviewing everything else.